# How to rotate the Inference hooks signing secret

Inference hooks (Claude Enterprise organizations only) send signed requests to your AI security server, which verifies the signature and returns an allow or deny verdict. Configuring the feature requires the `organization:manage` permission, held only by the **Owner** and **Primary owner** roles.

1. **Check the circuit breaker.** The breaker stops enforcement after sustained server failures and can reset on its own, but only while settings are unchanged since the trip. Rotation counts as a change. If you rotate while the breaker is tripped, the recovery checks end, and you must turn **Enforce verdicts** back on yourself once the server is fixed.
2. **Prepare the server for the switchover.** For a brief time after rotation, requests signed with the previous secret can still arrive, and your verification logic has to handle them.
3. **Click Rotate secret.** The button sits under **Request signing** on the Inference hooks settings page. In an organization with no secret yet, it reads **Generate secret** and creates the first one.
4. **Save the new value right away.** It is revealed once. The old secret can't be retrieved after rotation either.
5. **Install it on the server.** The cutover is immediate. No request is ever signed with both secrets, so there is no overlap period to lean on.

Turning Inference hooks off does not substitute for rotation. The signing secret, along with the endpoint configuration and custom headers, is kept whether you switch off **Enforce verdicts** or **Allow for your organization**. To replace the secret, use **Rotate secret**.